Balance sheet account reconciliations begin, but are not yet due for completion, on the same close day that the accounts receivable and accounts payable subledgers are fully reconciled. Also scheduled then are FX revaluation entries for balances held in foreign currency, any accrual journal entries still outstanding, revenue recognition together with deferred revenue adjustments, and inventory adjustments where they apply. In the month-end checklist of Anthropic's `close-management` skill, from the finance plugin in knowledge-work-plugins, these seven tasks form Close Day 2, written T+2.